**Runbook: taking an inventory of credentials stored for Claude Managed Agents**

This procedure lists every secret that an application keeps in the vaults of Claude Managed Agents, a beta feature. A vault is a container, and a credential is one secret inside it. Because credential endpoints are all nested under `/v1/vaults/{vault_id}/credentials`, the inventory proceeds one vault at a time.

**Step 1. Prepare the headers.** Each request needs an API key, a version header and the Managed Agents beta header. The key travels either in `x-api-key` or as `Authorization: Bearer <key>`.

**Step 2. Enumerate the vaults** with ListVaults:

```http
GET /v1/vaults
Authorization: Bearer <key>
anthropic-version: 2026-10-21
anthropic-beta: managed-agents-2026-04-01
```

Check the verb before sending, because `POST` on that same path is CreateVault and makes a new vault.

**Step 3. Enumerate the contents of each vault** with ListCredentials, sending the same three headers:

```http
GET /v1/vaults/{vault_id}/credentials
```

**Step 4. Inspect individual entries** with GetCredential, which returns the metadata for a single credential:

```http
GET /v1/vaults/{vault_id}/credentials/{credential_id}
```

**Step 5. Act on the findings.** An entry that needs changing is modified with UpdateCredential, a `POST` to the path from step 4. A secret that is missing from a vault is added with CreateCredential, a `POST` to the path from step 3.

Record the vault ID beside each credential ID in the inventory, since both appear in the path of any follow-up request for that credential.